**Which object does the "one tool at a time" setting belong to?**

My request builder for the Claude API has slots for `model`, `max_tokens`, `tools` and `messages`. I was about to add a fifth slot beside them to stop Claude from sending several tool calls in one turn. Is that the right level?

**Answer:** It goes one level deeper. The setting is `disable_parallel_tool_use: true`, and it is a field of the `tool_choice` object. It is not a top-level request parameter, so your builder needs a `tool_choice` slot with the flag inside it:

```json
{
  "tool_choice": {"type": "auto", "disable_parallel_tool_use": true}
}
```

Parallel tool use, meaning several `tool_use` blocks in one assistant turn, is on by default and stays on until you set this flag. With type `auto`, as shown here, the limit is at most one tool call per response.